A task built to test retrieval or tool use measures something else if the model already knows the answer. That risk arises when the subject is a real person, repository, paper or event that the model may simply recall. Choosing subjects that are sufficiently obscure, or sufficiently synthetic, keeps memory from doing the job in place of the intended work. The eval-audit-and-sweep skill, in the `rightmodel` folder of `anthropics/cwc-workshops`, lists this among its per-task checks as "Answerable from memory."